`PreSkillShellCommand` is a Claude Code hook event, available in v2.1.332 and later, that fires before an injected command. An injected command is a shell command that runs while a skill or a command such as `/security-review` loads. The event comes after the permission check that Claude Code applies to injected commands, which means the hook script is handed only the commands that cleared that check. Running a session in `bypassPermissions` mode does not switch the hook off: it still fires there.